**Q: What was Box using Claude for, per its webinar with Anthropic?**

Powering enterprise AI agents. One topic of the webinar "AI agents in the Enterprise: Leadership lessons and demos from Box and Anthropic" was how Box was putting Claude to work in agents across several use cases. Two were named: metadata extraction and search. The description ended that list with "and more," so these two were examples and not the complete set. Ben Kus, CTO at Box, was the company's featured speaker at the session.